**Tone adjustment in `/legal-response`**

`/legal-response`, a skill in Anthropic's Legal Productivity Plugin that drafts replies to common legal inquiries from templates, tells Claude to adjust tone on four factors. Audience covers internal vs. external, business vs. legal, and individual vs. regulatory authority. Relationship distinguishes a new counterparty, an existing partner and an adversarial party. Sensitivity separates a routine inquiry, a contentious matter and a regulatory investigation. Urgency is the difference between a standard timeline and an expedited response.